**Annotated File: A `change.md` With No Diff in It**

Each round of the Claude API hill-climbing workflow (`/claude-api hillclimb`) records its work in a `vN/` directory. In a categorization round, which follows a stall, `vN/change.md` carries bucket counts where the content diff would be. The layout and numbers here are illustrative.

```
Categorization round: 14 train-split failures remaining
artifact gap          3
grader disagreement   2
harness / infra       1
structural            4
variance              3
fits no bucket        1
```

**Where the counts come from.** A fresh analyzer subagent, isolated in the same way as the loop's usual analyzer, went through every failure left in the train split (the cases read while iterating). It read far enough into each transcript to name one of the five root causes.

**What the user hears.** Eleven of the remaining 14 failures are not artifact gaps, that is, facts that the model never had. The message states what each cluster needs, and work is then dispatched bucket by bucket instead of as one more content round.

**The structural row.** These four call for reorganizing the artifact being tuned: merging duplicated facts into one table, breaking up a monolith file, or repairing the routing. Extra copies of content that goes unreached do not address them.

**The variance row.** Here pass/fail flips between runs of identical code match the size of the round-over-round delta, so this lever has hit the noise floor. The response is to report best-so-far and offer more reps (repeated runs) or a different target.

**The last row.** One failure is deliberately left unassigned. A case that fits none of the five buckets indicates that the artifact may not be the bottleneck for that slice, and the offer to make is a change of target.